An operator of a Claude apps gateway can choose which TLS key exchanges the gateway offers on its outbound connections, and in what order of preference. A list such as `X25519MLKEM768:P-384:P-256:X25519`, separated by colons and most preferred first, goes in `CLAUDE_GATEWAY_KEY_EXCHANGES` on the gateway host (Claude Code v2.1.348 or later). Two failures are possible: the gateway won't start if a name is unknown, and a server with no acceptable entry in the list refuses the connection. For Postgres, the list applies only when `sslmode` is `verify-ca` or `verify-full`.

```bash
export CLAUDE_GATEWAY_KEY_EXCHANGES="P-384:P-256:X25519"
```